**Q: How do I show a "thinking" indicator in Streamlit while my Python support bot waits on Claude, then drop the answer into the assistant bubble?**

Nest a spinner inside the assistant message and fill an empty placeholder when the reply arrives, as Anthropic's customer support agent guide does:

```python
import streamlit as st
from chatbot import ChatBot

chatbot = ChatBot(st.session_state)

if user_msg := st.chat_input("Type your message here..."):
    st.chat_message("user").markdown(user_msg)

    with st.chat_message("assistant"):
        with st.spinner("Eva is thinking..."):
            response_placeholder = st.empty()
            full_response = chatbot.process_user_input(user_msg)
            response_placeholder.markdown(full_response)
```

`st.chat_input` collects the new message, and the next line echoes it as the user's turn. `ChatBot` is your class around the Anthropic SDK; its `process_user_input` method calls Claude and returns the reply text, and it expects `st.session_state.messages` to exist already. That text goes into the `st.empty()` placeholder through `.markdown(full_response)`. Eva is the example assistant's name.